An aquarium maintenance firm planned two assistants: one with the standard tools and one connected to its water-test server, with glue code between them.

One Claude Managed Agents agent can hold both. The body of `POST /v1/agents` (beta header `anthropic-beta: managed-agents-2026-04-01`) takes `name`, `model`, `mcp_servers` and `tools` at the top level. The `tools` array lists the built-in toolset, `agent_toolset_20260401`, beside an `mcp_toolset` for the MCP server, a remote provider of tools.

```json
{
  "name": "MCP Agent",
  "model": "claude-opus-5-6",
  "mcp_servers": [
    { "type": "url", "name": "my-tools", "url": "https://my-mcp-server.example.com/sse" }
  ],
  "tools": [
    {
      "type": "agent_toolset_20260401",
      "default_config": { "permission_policy": { "type": "auto" } },
      "configs": [
        { "name": "web_fetch", "enabled": false },
        { "name": "web_search", "enabled": false }
      ]
    },
    { "type": "mcp_toolset", "mcp_server_name": "my-tools" }
  ]
}
```

Both web tools are disabled here, and they should be enabled only when the job needs the web. Under the `auto` permission policy, a call can pause for approval. Answer `deny` when nobody is watching the run, and never answer `allow` to every paused call.